# Post-incident review: the rollback job that could not confirm its own work

**System.** A deployment job in a Claude Enterprise organization uses the Plugins API to change which version of a plugin members are served.

**What happened.** The team added a final confirmation step in the Python SDK:

```python
client = anthropic.Anthropic()

plugins = client.organization.plugins.list(owner_type="organization", limit=20)

for plugin in plugins:
    print(f"{plugin.id}: {plugin.name}")
```

The call lists the plugins in the organization's own marketplaces, newest first, and the loop requests further pages by itself. The rollback succeeded, but this listing did not.

**Cause.** The job's Enterprise Admin API key carried only `write:plugins`. That scope covers creating a plugin or a version, changing the served version, deleting a plugin, setting and removing installation settings, setting a marketplace's default and validating a marketplace. Reading is not part of it, and a list is a read.

**Fix.** The primary owner issued a key with `read:plugins` and `write:plugins` together, since a single key can carry more than one scope. The API's other two scopes, `read:org_audit` and `read:compliance_org_data`, are read-only and could not have replaced `write:plugins` for the rollback.

**What the confirmation now checks.** Each plugin object describes its versions in three fields. After a plugin is pinned to an earlier version, they look like this:

```json
{
  "served_version_id": "pluginver_01Km7tL4pR9xF5sU2zV3jP6q",
  "served_version_pinned": true,
  "latest_version_id": "pluginver_01Jd5sK2nQ8wE4rT6yU1iO3p"
}
```

The two `pluginver_` IDs differ because the newer version is still stored but is not served. The job passes when `served_version_id` matches the version it rolled back to.